A trade journalist is writing about why drug makers feel less prepared for AI than their plans suggest. Her editor wants the article to name the actual rules involved rather than say "regulation."

Four are named in Anthropic's Enterprise AI Transformation Guide for Life Sciences: GxP, 21 CFR Part 11, FDA guidance, and the EU AI Act. The guide says frameworks like these "demand rigorous compliance" from life sciences organizations adopting AI. Because it introduces them with the word "like," she should present the four as examples and not as a complete list.

Anthropic offers them as one reason for the gap shown in Deloitte's 2026 State of AI in the Life Sciences and Healthcare Industry report, where just 28 percent of healthcare and life sciences companies felt ready to handle the risk and governance that come with agentic AI.